# Timeline of an MCP-app widget, from build to render

Anthropic's `build-mcp-app` skill spreads the work for an in-chat widget across several moments.

**Build time.** The package `@modelcontextprotocol/ext-apps` provides a self-contained browser build of roughly 300KB under the `app-with-deps` export. After setting up `require` through `createRequire(import.meta.url)`, the build loads it with `readFileSync(require.resolve("@modelcontextprotocol/ext-apps/app-with-deps"), "utf8")`. The minified ESM's closing `export{…}` becomes `globalThis.ExtApps={…}`, with each exported name mapped to its local name, and the result replaces the `/*__EXT_APPS_BUNDLE__*/` comment in the widget HTML.

**Tool call.** The server's handler converts external images before returning them. A `toDataUrl` helper fetches each one with `AbortSignal.timeout(5000)`, reads `content-type` (or assumes `image/jpeg`), and produces `data:${mime};base64,…`. On failure it yields `undefined` and the handler keeps the original URL:

```ts
it.thumb ? { ...it, thumb: await toDataUrl(it.thumb) ?? it.thumb } : it
```

**Widget startup.** An inline `<script type="module">` destructures `App` from `globalThis.ExtApps` and, inside an async immediately invoked function, runs `new App({ name: "…", version: "…" }, {})`.

**Connection.** A theme handler is attached before connecting and then run once by hand:

```js
function applyHostContext(ctx) {
  document.documentElement.classList.toggle("dark", ctx?.theme === "dark");
  if (ctx?.styles?.variables) applyHostStyleVariables(ctx.styles.variables);
}
app.onhostcontextchanged = applyHostContext;
await app.connect();
applyHostContext(app.getHostContext());
```

**Styling.** When the context includes variables, `applyHostStyleVariables` copies the host's `--color-*`, `--font-*` and `--border-radius-*` tokens onto `:root`. A host that provides none leaves the widget on the hex fallbacks written inside its `var()` calls, such as `var(--color-text-primary, #0f1111)`.